**Q: I'm good at prompting. Why shouldn't I just work with an AI agent privately and post the finished document for my team, rather than doing it on a shared Asana task?**

Asana Chief Product Officer Arnab Bose addressed this in Anthropic's September 29, 2026 article on how Asana builds human-agent teams with Claude. He granted that a highly AI-fluent person could probably get great quality responses from a one-on-one agent. The trouble, in his view, comes at review: colleagues "don't know what the prompt was and what the back-and-forth was," so if they disagree with the guidance you gave, they cannot get aligned on it. A shared task keeps the request, the pushback and the output in one place, and reviewers can also revise the instructions that produced the output.